A graduate student named Priya has two things she wants Claude to keep: forty research papers for her thesis, and her advisor's fixed method for summarizing each one. She isn't sure where either should go in the Claude apps.

The deciding question is purpose. Projects exist to store knowledge that Claude references, so the papers belong in a project, where Claude draws on them in every conversation within it. Skills exist to define processes that Claude executes, so the advisor's method belongs in a custom skill that records the steps, their order and the methodology. Priya can build that skill by describing it to Claude in a new chat, uploading a sample summary, and choosing Save skill. Skills require Code execution and file creation; outside Team and Enterprise plans, she turns it on under Settings > Capabilities.